**Getting the connector token for a tunnel**

Running a tunnel takes a connector token, a value that should be handled as a credential. A developer who knows the tunnel's ID and needs that token sends a POST request to `/v1/tunnels/{tunnel_id}/reveal_token` on the Claude API. This operation is named Reveal Tunnel Token and belongs to the Tunnels API, a research preview that requires `anthropic-beta: mcp-tunnels-2026-06-22` and can change with no deprecation period.